**My cost spreadsheet treats a Claude cache read as 10% of the input price for every model. That's still the rule, right?**

It needs a per-model column, because the price of a prompt caching read on the Claude API varies. As a share of each model's base input price:

* **2.5%:** Claude Fable 5.2, Claude Mythos 5.2, Claude Fable 5.1, and Claude Mythos 5.1
* **5%:** Claude Opus 5.6, Claude Opus 5.5, Claude Sonnet 5.6, and Claude Sonnet 5.5
* **10%:** other models, such as Claude Opus 4.7

On Claude Opus 4.7, 10% of the $5 per million token input price is $0.50. On Claude Opus 5.6, 5% of $4 is $0.20, so a flat 10% would double your estimate for that model's reads.